A Zoom integration that views and manages phone information can work at two levels, and Zoom's classic OAuth scopes give each level its own name. For one's own data, the description "View and manage your phone information" belongs to the scope `phone:write`. For everyone's data, "View and manage all users' phone information" belongs to `phone:write:admin`. Both descriptions come from `skills/oauth/references/classic-scopes.md` in the Zoom plugin for Claude, found under `partner-built/zoom-plugin` in anthropics/knowledge-work-plugins.